An engineer on a food delivery app wants one agent to write backend features from start to finish. He doesn't want the work split among helper agents, yet he would like the agent to ask another model for direction when a design choice gets hard.

In Claude Managed Agents (beta), that means enabling the advisor, a model the session's primary thread consults mid-turn, while switching delegation off. Adding the advisor alone is not enough for his goal, because `subagents` and `workflows` are on by default in a `multiagent_20261001` block. He disables both explicitly with the Python SDK:

```python
agent = client.beta.agents.create(
    name="Backend engineer",
    model="claude-sonnet-5-6",
    system="You implement backend features end to end.",
    multiagent={
        "type": "multiagent_20261001",
        "advisor": {"type": "enabled", "model": "claude-opus-5-6"},
        "subagents": {"type": "disabled"},
        "workflows": {"type": "disabled"},
    },
)
```

The `claude-sonnet-5-6` agent now does the implementation itself and can consult `claude-opus-5-6`.